`Basic_RAG_With_LlamaIndex.ipynb` is a notebook that helps developers build RAG pipelines with LlamaIndex. RAG stands for retrieval-augmented generation, and LlamaIndex is a data framework for LLM-based applications that benefit from context augmentation. The notebook comes first among the six cookbooks in the `third_party/LlamaIndex` folder of the Claude Cookbooks repository, `anthropics/claude-cookbooks`, where each cookbook is about building LLM applications using Anthropic and LlamaIndex.